The switch worked, and the message after it failed. That is the bug report for a debate-practice app on Claude Opus 5.6, where students can turn off the second model's coaching input halfway through a round.

Turning it off removes the Claude API advisor tool (beta) from `tools`. That edit, like a change to the tool's `model` or `caching`, invalidates the thinking blocks already in the history, and Claude Opus 5.6 enforces the history-editing check on every account. The developer knew this and set `thinking.block_binding.prefix_mismatch_behavior` to `"drop_block"`, but only on the request that removed the tool.

The setting, which is under the beta `thinking-binding-controls-2026-08-01`, is required on the editing request and on every later request. She stores a flag on the conversation and, from the edit onward, always sends `"drop_block"` with that beta. She keeps `advisor-tool-2026-03-01` too, so that old `advisor_tool_result` blocks are accepted.